**I ran `/security-review` in Claude Code and it quit right away with a git complaint about an "ambiguous argument". I never typed a git command. What happened?**

`/security-review` runs git itself. It builds its review context by diffing your branch against `origin/HEAD`, the local ref that records which branch is the default on your `origin` remote. When that ref doesn't exist, the commands gathering the diff fail and the review stops before it starts:

```text
Error: Shell command failed for pattern "!`git diff --name-only origin/HEAD...`": [stderr]
fatal: ambiguous argument 'origin/HEAD...': unknown revision or path not in the working tree.
```

Your message may quote `git log` or a different `git diff` instead, with the same cause. Create the `origin/HEAD` ref, then rerun `/security-review`.